**Giving the Zoom Contact Center iOS SDK a user name and cache folder**

To supply a user name, a cache folder and any share settings to the Zoom Contact Center SDK on iOS, an app puts them on a context object and sets that object on the SDK's shared interface. Share settings are the optional part. According to the contact-center iOS lifecycle reference in the Zoom plugin for Claude (a partner-built plugin in `anthropics/knowledge-work-plugins`), the object is a `ZoomCCContext`, and this three-step procedure is called context initialization:

```
1. Create ZoomCCContext
2. Configure user name, cache folder, optional share settings
3. Set context on ZoomCCInterface.sharedInstance()
```